Amazon Bedrock (`bedrock-runtime`) was one of five cloud offerings that carried Claude Opus 5.6 and Claude Sonnet 5.6 when both launched on December 21, 2026. The other four were:

- Claude Platform on AWS
- Claude in Microsoft Foundry
- Claude Models on Google Cloud (Anthropic managed)
- Claude Models on Google Cloud (Google managed)

Both models were also on the Claude API. For Claude Opus 5.6, cloud platform users were told to check that they meet its data retention requirement.